**Q: When the anthropics/healthcare fraud-detection skill flags a pair of procedure codes, what written policy does it lean on to review the finding?**

A: Findings from detector D2, the deterministic check built on NCCI Procedure-to-Procedure edits, are adjudicated with two policy text files. `policy/mln1783722.txt` is the MLN document on modifier 59, and `policy/ncci-policy-ch1.txt` is the prose of NCCI Chapter 1. Both are taken from CMS PDFs, under the fetch kind `pdf`, at this pattern:

```
cms.gov/files/document/<slug>.pdf
```

Their cadence is static, although the documents are occasionally renumbered.